**Timeline: run-time controls and capabilities in the Claude Agent SDK for TypeScript, 0.1.25 to 0.2.20**

Between versions 0.1.25 and 0.2.20, the Claude Agent SDK for TypeScript picked up a series of fields, options and switches. They are told here in release order.

Three small additions came first. Version 0.1.25 extended `SDKSystemMessage` with a `skills` field holding a list of available skills. Version 0.1.27 followed with a `plugins` field on `Options`, and version 0.1.30 introduced the `--max-budget-usd` flag.

Version 0.1.45 brought two larger features together. One was support for Microsoft Foundry. The other was structured outputs: an agent could now return JSON that had been validated against a schema supplied by the developer.

Beta features became reachable in version 0.1.58 through the new `betas` option. At that release it supported one value, `'context-1m-2025-08-07'`, which enabled a 1M token context window on Sonnet 4 and Sonnet 4.5.

In the 0.2 series, version 0.2.15 added notification hook support and a way to stop work in progress. The Query interface gained `close()`, a method for forcefully terminating a running query.

Version 0.2.19 then added an environment variable for opting into the new task system, and version 0.2.20 listed the same addition again:

```
CLAUDE_CODE_ENABLE_TASKS=true
```

These additions are reached in different ways. `betas` and `plugins` are passed as options, `--max-budget-usd` is a flag, `CLAUDE_CODE_ENABLE_TASKS` is an environment variable, `close()` is called on a Query, and the `skills` field on `SDKSystemMessage` is read from a message.